**You changed the encryption key. Are worker tokens safe now?**

Not yet. After a rotation prompted by a possible leak, someone holding the previous encryption key and an old backup remains able to sign tokens for workers in self-hosted Claude Managed Agents. The fix belongs in the upgrade, immediately after you back up the database. Stop all servers and remove the signing key so that the new release generates a fresh one at startup. The statement is `DELETE FROM store_config WHERE key = 'worker_token_key';`.